An engagement census checks which prompt instructions a model really followed across a set of runs. In one measured cost-reduction case for a Claude-powered app, the census showed that a forced-reasoning ritual was fully ignored, while a plan-file instruction was obeyed in 17 of 20 runs. Deleting all of that text saved nothing. The result says more than "models ignore dead text": the scaffolding that was followed was not where the cost lived either.